An `InvalidParams` error on a webhook refresh is what follows when an MCP server stops accepting arguments that were valid at subscribe time, because each refresh re-sends the original `arguments`. To prevent this, SEP-3415, the Final Events extension proposal of 2026-10-05 for Model Context Protocol revision `2026-07-28` onward, tells servers (SHOULD NOT) to avoid tightening an event type's `inputSchema` so far that earlier arguments turn invalid.